Where should a museum's catalog-enrichment agent run? Its developer wants to use Managed Agents with Claude Opus 5.5, and the agent must keep its reasoning across many steps. The museum has both Google Cloud and AWS options open.

Preserved thinking determines whether Claude can use thinking blocks from earlier turns. For Managed Agents it is listed on three platforms: the Claude API, Claude Models on Google Cloud (Anthropic managed), and Claude Platform on AWS. Claude Opus 5.5 has it on all three, always on.

The other five list it for the Messages API only: Amazon Bedrock, Amazon Bedrock (bedrock-runtime), Claude Models on Google Cloud (Google managed), Microsoft Foundry (hosted on Anthropic), and Microsoft Foundry (hosted on Azure).

On Google Cloud the fit is therefore the Anthropic managed offering, and on AWS it is Claude Platform on AWS, not either Bedrock platform.